After moving its buckets from Amazon S3 to Google Cloud Storage, a weather-data provider kept the function that builds the filename for answers to Anthropic's flagged-message reports. That function now needs a second branch.

With Enterprise Frontier Safeguards (beta), one way to answer such a report, called a Safety Case, is to write a response file into the bucket that holds your Safety Cases. The location differs by storage provider:

```text
Amazon S3:
review-responses/<case_id>.json

Google Cloud Storage bucket set up with the Terraform file from the Claude Console:
<organization ID>/review-responses/<case_id>.json
```

For a Google Cloud Storage bucket set up that way, the function must put the organization ID in front of the path it used on Amazon S3. Location alone isn't enough: check each file against Anthropic's rules for a valid file, since only a valid file counts as a response.